An edit made on purpose is how Claude Code confirms that the Claude API reports changes to the history ahead of `thinking` blocks. Once it has checked whether your integration is affected, it runs that confirmation with three test requests. You pay the model's normal rates for them, and you are told the cost and asked to approve in advance. This is the Scope step, which opens `/claude-api preserved-thinking-migration` in the `claude-api` skill.